A developer named Tomasz maintains the authorization server for an invoicing tool whose remote connector holds a Verified listing in the Claude directory. His login page already offers email and a work sign-in. He has wired up account creation through Claude accounts and assumes that the login page can stay as it is, since new users start inside Claude.

It can't stay as it is. A connector that offers signing in with Claude, which is in beta, must add a Claude button to its authorization server's login page. The button belongs next to the other login options, so Tomasz places it alongside the email and work sign-in choices. During setup, while his OAuth app is still in testing, he shows that button only to his test users. He shows it to everyone when he submits the sign-in option for review.